**Q: I assume True/False and multiple-choice questions are allowed when evaluating an MCP server with the mcp-builder approach. Am I right?**

Yes, both formats are allowed. Anthropic's MCP Server Evaluation Guide, in the mcp-builder skill, requires that evaluation questions demand deep understanding rather than surface-level knowledge, and it names these two formats as ways to pose such questions. A complex idea may be framed as a True/False question that requires evidence to settle. A question may also use a multiple-choice format in which the LLM has to search different hypotheses. The short form of the answer does not relax the underlying rule that the question must call for deep understanding.